**Support ticket: "Our Claude Haiku 5.5 agent is slow, and its conversation keeps growing"**

**Customer:** Our agent reviews a large codebase through the Messages API on Claude Haiku 5.5. We use message threads. Runs take too long, late requests are expensive, and the biggest repositories don't fit in context at all. We tried to add compaction on demand.

**Response:** These are three separate issues.

*Compaction.* Message threads are in beta and do not support compaction on demand, nor most context editing. They accept one form of threshold compaction, which compacts when the conversation reaches a set token count, on the Claude API, Claude Platform on AWS and Claude in Microsoft Foundry.

*Expensive late requests.* If you use compaction at a token threshold, check `trigger`. It defaults to 150,000, whereas Claude Haiku 5.5 bills every token of a request at 5 times the price once the prompt passes 100,000. Take the largest growth your prompt shows between requests, subtract it from 100,000, and go a little lower. With the 15,000-token file reads you describe, that is slightly under 85,000. For scale, Anthropic tested 10,000-token turns and found 90,000 cost 70% less per request than the default.

*Repositories that don't fit.* Work exceeding one context window calls for an orchestrator: break the review into parts and hand them to lower-cost models. It is one of two multimodel shapes Anthropic measured, the other being an advisor, and both are narrower levers than prompt caching.

*Run time.* State in the prompt that time matters and show the model how much has elapsed. Anthropic's internal, directional tests recorded 7% to 47% less time in exchange for a few points of score, so check that your review quality can absorb it.